**Q: I run a small shop in Malaysia and spotted Taokeh while browsing the Claude marketplace. If I add it, what does Claude actually get to do with my accounts?**

Two things: read and draft. The Taokeh connector links Claude to one company in Taokeh, the accounting software for Malaysian small businesses. Once linked, Claude can read that company's live books and answer questions from them. It can also file drafts, which are pending entries that wait in Taokeh for a person to approve. The listing states the limit in four words: "Nothing posts by itself." A draft that Claude files stays a draft until someone at your company approves it inside Taokeh.